One email reaches a quoting clerk with six drawings attached, each for a different part, some due in spring and some in summer. A week later the customer sends a corrected version of the package. She needs to know how many jobs to log.

The customer-inquiry-intake skill in the Claude for Manufacturing plugin counts one. A multi-attachment RFQ (a customer's request for a quote) is one inquiry with several line items, never several inquiries. The differing dates aren't treated as an error: different parts in one package can legitimately carry different dates and quantities, so the intake form holds those values per line.

For the corrected package, Claude detects whether the request revises an earlier RFQ. If it does, Claude links the two rather than creating a duplicate.